To fetch a first page of chat metadata from the command line, send the compliance API key as a Bearer token in the `Authorization` header, add the version header, and request the chats path on `api.anthropic.com`:

```bash
curl https://api.anthropic.com/v1/compliance/apps/chats \
    -H 'anthropic-version: 2026-10-21' \
    -H "Authorization: Bearer $ANTHROPIC_COMPLIANCE_API_KEY"
```

Here the shell variable `ANTHROPIC_COMPLIANCE_API_KEY` holds the key. The path being called is List chats, `GET /v1/compliance/apps/chats`, in the Claude Compliance API.